**Paying for depth only where a Claude Managed Agents team needs it**

Roles in a multiagent team differ in how much judgment they need. A researcher that must weigh which findings fit a task benefits from more tokens per inference call, and an agent that only formats or triages can have that spend capped. Claude Managed Agents, in beta, handles this per role through the `effort` field in each agent's `model` object: `high` for the researcher, `low` for the simpler role. Accepted levels depend on the model, and an unsupported pairing is rejected at create time.